**We have `mypy` in the repo, though honestly nobody looks at it much. Worth running for the `anthropic` v1 migration, or is grep enough?**

Run it. With the `anthropic` Python SDK 1.x installed, nearly every call site that the upgrade missed shows up as a type error, so a type checker such as `mypy` or `pyright` gives you a strong list of leftovers. Install 1.x before the run, because the errors come from checking your code against the new release. "Nearly every" is not "every", so use the type checker alongside your searches for old patterns rather than in place of them. Also confirm that `python -m compileall -q <scope>` passes, and run the tests if they work without credentials.